A job queue at a solar installer retries any task that times out. Sometimes the retry of "put this technician on the field team" fails with a 400, even though the technician shows up on the team in Claude Enterprise.

The first attempt succeeded. Adding a group member through the Admin API (`POST /v1/organizations/rbac_groups/{rbac_group_id}/members`, scope `write:rbac_groups`) is not idempotent, which means repeating it doesn't give the same result: a request for someone already in the group returns 400. An add that goes through returns this object:

```json
{
  "type": "rbac_group_member",
  "rbac_group_id": "rbac_group_01UvWxYzAbCdEfGhIjKlMn",
  "user_id": "user_01AbCdEfGhIjKlMnOpQrSt",
  "email": "jane@example.com",
  "created_at": "2026-07-09T18:00:00Z"
}
```

Before retrying, the worker can list the group's members and skip the add when the `user_id` is there. Treating every 400 as success would be wrong, because a group provisioned by an identity provider (`source_type: "scim"`) also answers 400 to an add.